"I'll now run X" appears as the last line of a turn, and no tool call follows. Claude Fable 5 does this only occasionally, far along in a long session, and it may similarly request permission that it does not need. Answering "go ahead and do it end to end", or simply "continue", is sufficient. An accompanying checkpoint instruction spells out when a pause is warranted (a destructive or irreversible action, a real scope change, input only the user can provide), and a system reminder covers autonomous pipelines. The behavior is known as early stopping.